**What `thread_not_found` reveals about late result support**

`thread_not_found` is the `error.details.error_code` of a 404 that a continue request can receive on a Claude Messages API message thread (beta, `message-threads-2026-08-12`). A continue request sends only the new messages of a server-stored conversation. With async tools, the code has a further role. Certain threads accept no late results (async call results delivered on a later request), and this error is the sole way you learn that. The 404 doesn't state its cause, so expiry and refusal of late results look the same. On some threads, every request with a later result gets the error.